**Q: My GitHub MCP server exposes a lot of tools. Do I really have to list each one to allow or block them for a Claude Code subagent?**

No. A subagent's `tools` and `disallowedTools` frontmatter fields accept entries covering a whole MCP server:

- `mcp__github__*` in `tools` gives the subagent every tool from the `github` server.
- `mcp__github` or `mcp__github__*` in `disallowedTools` withholds that server's tools.
- `mcp__*` in `disallowedTools` withholds every MCP tool from any server.

This definition drops all `github` server tools and keeps the subagent's other tools:

```yaml
---
name: local-only
description: Inherits every tool except those from the github MCP server
disallowedTools: mcp__github
---
```